**Whose hours are in a Claude Opus 5.6 time estimate?**

*New here. I asked how long a refactor would take, and the reply talked about the model's own writing speed. Did something leak?*

Nothing leaked from your side. The API gives Claude Opus 5.6 a short system prompt note stating its approximate writing speed, and the model might mention that speed or repeat the note in a reply. Claude Opus 5.6 uses the figure to make rough time estimates. For a task you hand it, the estimate usually assumes that the model does the work, so the number for your refactor most likely describes the model's time and not a human developer's. If you want a schedule for people, ask for a timeline and say who will do the work.